**Troubleshooting a custom Claude plugin**

These entries cover plugins built in Claude on a paid plan (Pro, Max, Ultra, Team or Enterprise). A skill is the plugin component that holds knowledge or a workflow, anything from a short formatting preference to a full methodology.

**A skill doesn't load when expected.**
*Likely cause:* the description is too vague. Claude reads each skill's description and draws on the skill when that description matches the current work.
*Fix:* restructure the description into three parts: what the skill does, when to use it, and what it covers. You can also invoke the skill directly by typing / in the prompt and choosing it from the slash menu.

**One broad skill activates unreliably.**
*Likely cause:* its scope is too wide. Focused skills with specific descriptions tend to activate more reliably than broad ones.
*Fix:* keep each skill focused. When a task spans several areas, Claude composes multiple skills.

**The skill runs, but the output is off.**
*Symptoms:* a step is missing, the criteria need adjusting, or the format isn't right.
*Fix:* tell Claude what is wrong. Claude can update the plugin, and you save it again. Reading the plugin's files right after Claude builds them can catch such gaps sooner.

**A long task keeps hitting context limits.**
*Likely cause:* too much is being processed in one pass.
*Fix:* consider sub-agents, the specialized helpers a plugin can include, which let Claude split work across separate context windows. They also suit workflows that pull from several tools at once.